`default` is the profile that Claude's `ant` CLI treats as active until you make another profile active. Each sign-in is stored under a profile, and the active profile is the one that a command falls back on when it names none. That fallback covers `ant auth login` as well. Naming a profile during a sign-in, with the `--profile` flag or the `ANTHROPIC_PROFILE` environment variable, makes the named profile active in place of `default`.

```bash
# Stores the sign-in under "work" and makes "work" the active profile
ant auth login --profile work
```